**Once I resume an agent that risk detection auto-paused on self-hosted Claude Managed Agents, it's cleared and back to how it was, right?**

Neither part holds. Resuming doesn't exempt the agent: the next risk detection check can pause it again. It also doesn't restore the earlier state, because the pause ended the sandboxes of all of the agent's sessions and resuming doesn't bring them back.

The resume itself is an administrator's action, done by clicking **Resume** on that agent's page in the console. Before doing so, it's worth opening the **Risk detection** page, selecting the risk and then a session, and reading the finding, the evidence and the recommended fix.